**"Access previously saved Claude Science work on this computer"**

This setting in the Claude Science desktop app (closed; Claude Science is now in Claude) sits under **Settings** > **General** > **Account**. Selecting **Review** next to it gives access to projects created under another sign-in on the same computer, which don't appear automatically but are still in that sign-in's folder. The **Review** button on the banner at the top of the home screen does the same. On Team and Enterprise plans, no banner plus a grayed-out setting means your admin controls it.